Why can the chat assistant reach a code repository in one Slack channel but not another? Mei, an engineering manager, asks this after two of her teams compare notes.

The `config-guide` skill in the `claude-tag-troubleshoot` plugin points to how @Claude, the agent that responds when tagged, is set up. According to that guide, @Claude is configured in the claude.ai admin settings through a small set of layered objects: **agents**, **agent scopes**, **identity profiles**, and the **presets, connections, repos and instructions** attached to them. The guide states that the layering "decides what any given session can see and do."

So what a session has access to is settled by how those objects are layered in the claude.ai admin settings, and that is where Mei should look when comparing the two channels.